**Setup succeeded, but the repair has one more move**

Success from a repeated setup run on a Claude Enterprise MCP tunnel leaves something to do on Helm, Argo CD and Docker Compose alike. Perhaps setup stopped an install partway, or broke off another procedure; finish whichever it was. Perhaps nothing was in progress. Then a certificate authority (CA) may have been added during the run, and you check whether to follow "Switch to a CA that setup added."